Jonas, a data analyst, connected his teammate's Git repository to Cowork a month ago. The teammate says she pushed two new packages yesterday, but Jonas doesn't see them in his list and is thinking of deleting the repository and adding it again.

There is a simpler way. The repository is acting as a marketplace, a Git repository of plugin packages that Cowork installs from, and Cowork can pull its latest plugins. Jonas opens **Customize** in the sidebar, selects **Plugins**, and selects **Check for updates** on that marketplace. Because his teammate publishes often, he can also turn on **Sync automatically** rather than checking by hand each time. The first option is a manual pull from the repository, and the second is a setting he leaves on.